**Side by side: the first and second question about one long document (Claude Messages API, Python)**

A reader wants to ask `claude-opus-5-6` several questions about a 50-page legal agreement. The agreement stays the same and the questions change, so the request separates them. A short instruction block comes first in `system`, the full text follows in a second block with `cache_control`, and the question sits in `messages`. The document is cached as part of the prefix, and the question stays uncached.

```python
import anthropic

client = anthropic.Anthropic()

def ask(question: str):
    return client.messages.create(
        model="claude-opus-5-6",
        max_tokens=1024,
        system=[
            {"type": "text",
             "text": "You are an AI assistant tasked with analyzing legal documents."},
            {"type": "text",
             "text": "[Insert full text of a 50-page legal agreement here]",
             "cache_control": {"type": "ephemeral"}},
        ],
        messages=[{"role": "user", "content": question}],
    )

first = ask("What are the key terms and conditions in this agreement?")
second = ask("Which clauses cover termination?")
print(first.usage.model_dump_json())
print(second.usage.model_dump_json())
```

If the second call arrives within the cache lifetime, the two `usage` objects compare like this:

| Field | First call | Second call |
|---|---|---|
| `input_tokens` | user message only | user message only |
| `cache_creation_input_tokens` | entire system message, agreement included | 0 |
| `cache_read_input_tokens` | 0 | entire cached system message |

The first call reads nothing from the cache because no hit is possible yet. The second call creates nothing new because it reuses the stored system message. In both calls the agreement stays out of `input_tokens`, although the size of that field changes with the length of each question.